The Azure hosting of Microsoft Foundry, named Microsoft Foundry (hosted on Azure), gives classifier refusals the status Available in the Messages API. A classifier refusal is what the API returns when a safety classifier, a check on requests and responses, declines a request. Coverage there spans three model families: Opus through Claude Opus 5.5 and Claude Opus 5, Sonnet through Claude Sonnet 5.6 and Claude Sonnet 5.5, and Haiku through Claude Haiku 5.5. No other platform lists fewer models for the feature.